**Skills and the Claude directory**

A skill teaches Claude a workflow: the steps, the defaults, and what good output looks like. The Claude directory doesn't accept a skill as a standalone submission. A developer who wants a skill listed has to package it in a plugin and submit the plugin. That plugin can consist of skills only, with no MCP connector, and still be complete.